A language-learning app sends everything, from flashcard hints to essay feedback, to the legacy Claude Opus 5.5. Before renewing that choice, the developer wants to see what else is on offer and at what price.

Alongside Claude Opus 5.6, the current lineup has three models, each with a 1M-token context window and 128K max output on the synchronous Messages API. Prices are input / output per million tokens, and effort defaults are for the Claude API:

- Claude Fable 5.2: $8 / $40, `high` default effort, June 2026 reliable knowledge cutoff
- Claude Sonnet 5.6: $2 / $10, `medium`, October 2026
- Claude Haiku 5.5: from $0.10 / $0.50, `medium`, June 2026

Adaptive thinking, where the model decides how much to think, is always on for Fable 5.2 and Sonnet 5.6; Haiku 5.5 is listed as adaptive without that label. Against Opus 5.5's $4 / $20, Sonnet 5.6 costs half.